`CLAUDE_CODE_DISABLE_PERMISSION_PROMPT_NOTIFY_HOOKS`, available in Claude Code v2.1.233 or later, stops Claude Code from running your `Notification` hooks for unanswered permission requests when set to `1`. It applies to sessions where Claude Code sends those requests to the Agent SDK's `canUseTool` callback, which is how Claude Desktop and the VS Code extension host Claude Code. In terminal sessions the variable has no effect.

```json
{
  "env": {
    "CLAUDE_CODE_DISABLE_PERMISSION_PROMPT_NOTIFY_HOOKS": "1"
  }
}
```